**Do MCP servers behind a tunnel still need a login?**

Our servers are only reachable internally and through a Claude Enterprise MCP tunnel. I thought the tunnel's encryption made sign-in redundant.

**Answer:** They still need it. Require OAuth on every MCP server, following the [MCP authorization specification](https://modelcontextprotocol.io/specification/2025-11-25/basic/authorization). Also check whether OAuth sign-in has to be set up through the tunnel itself for your servers.

Encryption and sign-in address different threats. The tunnel's TLS session, which runs from Anthropic to the proxy in your network, keeps systems along that hop from reading or changing MCP payloads. It doesn't prove that a request came from Anthropic, and the tunnel doesn't authenticate to your servers. OAuth is the layer that prevents unauthorized use of MCP tools once traffic has reached a server.